**Where a scan learns who is trusted and what is intended**

Statements about trusted users and intended behavior influence a Claude Security plugin scan in Claude Code, so the places where your project makes such statements should reflect the system as it is now. Besides any notes or files that you hand to the scan yourself, it weighs two project documents on these points. Those documents are the README and `SECURITY.md`, and both should be kept current.